A shipping insurer's engineer keeps a side script that dumps every prompt from an internal cargo-report assistant into a spreadsheet. A colleague says the platform may already hold copies, so the engineer asks whether the team can open them and retire the script.

On Claude Models on Google Cloud (Anthropic managed), an organization with access to Enterprise Frontier Safeguards (EFS, in beta) may have copies of API requests and responses kept by workspaces that are configured to retain data. A kept copy isn't automatically readable. The team can read one in exactly two cases:

- It has connected **Safety Case and Transcript storage**.
- Anthropic flags the copy for the team's review.

Without that storage connection, the engineer would see only what Anthropic flags. A team that wants to read other copies has to connect **Safety Case and Transcript storage**.